Spelling mistakes, grammar errors, and faulty punctuation in a Word document can be covered by a single request to Claude: "Proofread for spelling, grammar, and punctuation." You make the request in Claude for Word, Anthropic's add-in for Microsoft Word on Pro, Max, Team, and Enterprise plans. It works with `.docx` files, so a legacy `.doc` file must be saved as `.docx` first. Client-facing documents should remain under human oversight.